**We never set up transcript logging on our Claude app. So synthetic test cases are my only option, yes?**

Synthesis is actually last on the list, and you've skipped two better sources. Directly after production logs come bug reports, support tickets and "this went wrong" examples. Ask whether a channel or tracker collects them, and mine it for eval inputs, the cases your app gets run and graded on. Inputs that somebody complained about are often the most valuable you can include. The same fallback applies when logs exist but the app's owner isn't comfortable using them. Hand-written examples from the developer come third, and cases synthesized from the codebase come fourth.